**Q: Is the MCP Registry stable enough that I can treat its data as permanent?**

Not yet. The MCP Registry, the official registry of Model Context Protocol (MCP) servers, is currently in preview. Before it reaches general availability, it may go through breaking changes, and its data may be reset. Anything you build on top of it should be able to cope with an interface that changes or with entries that disappear in a reset. If you run into a problem while using the preview, report it in the project's GitHub issue tracker at https://github.com/modelcontextprotocol/registry/issues.